# Three ways of looking at a plant problem, compared

Anthropic's Claude for Manufacturing plugin, a reference implementation provided as is, has three skills that examine what went wrong on the floor. They differ in the question asked, the evidence read and the action drafted.

| | `daily-production-report` | `breakdown-diagnosis` | `root-cause-capa` |
|---|---|---|---|
| Sample prompt | "how did we do yesterday?" | "The machine is down" | "why did this happen?" |
| Material | Output against plan, OEE (overall equipment effectiveness) in three separate components, downtime, scrap, movement since last week | Sensor window before the failure, repair history with technicians' closing notes, photos, the manufacturer's troubleshooting tree | Sensor history, inspection measurements, maintenance records, prior tickets |
| Ranking | Downtime by minutes and by frequency of stops | Likely causes; in batch mode, every machine by the pain it causes | Candidate causes, with evidence for and against each |
| Next step offered | One specific schedule move per exception, with what it displaces | The cheapest test that tells causes apart, and a preventive-maintenance change | The cheapest test that would settle the cause |

The daily report is the broad view. It states scrap and downtime in dollars and picks out the exceptions that need a decision that day. The plugin's README puts the manual effort it replaces at 60 to 90 minutes of a supervisor's time.

`breakdown-diagnosis` centers on equipment, and safety implications always come first in its answer. The maintenance change it drafts is meant to stop the failure from happening again.

`root-cause-capa` investigates a nonconformance, meaning parts that violated a requirement. It has a precondition of its own: the records go on one timeline only after a check that the systems' clocks agree, and no correlation is drawn when they do not. Its control charts and clustering are computed.